Two teams at a ticketing company compare notes after discounting their repeated Claude input. The long-running debugging agent became several times cheaper, while the quick lookup agent improved much less, and its owner wonders what went wrong.

Savings from prompt caching on Claude Platform vary with turn count, because shorter loops re-read less. Anthropic's internal, directional measurements, with each model at its default effort, show average token cost per task without caching as a multiple of the cached cost:

| Workload | Model | Without caching |
| --- | --- | --- |
| SWE-bench Pro | Claude Opus 5.5 | 3.3x |
| SWE-bench Pro | Claude Sonnet 5.5 | 3.1x |
| Claude Managed Agents task set, short sessions | Claude Haiku 5.5 | 1.7x |
| Small bug-triage agent | Claude Sonnet 5.5 | 7.3x |

A smaller gain on a short loop is consistent with this spread.